**Q: If I ask Claude to diagnose my confusion, explain the concept and then make a lesson, a workbook and a concept map, won't it run out of steam? I worry the last pieces will read like someone else wrote them, at the wrong level for me.**

Claude Opus 5.5 remains persistent across that entire sequence. It opens with diagnostic questions until it identifies the specific misconception, rebuilds the explanation from that gap, and goes on to create all three artifacts. The writing holds up along the way: the explanation, the lesson, the workbook and the concept map share one consistent voice, pitched to your actual level of comprehension.